**I assumed the browser-use-demo quickstart was Anthropic's showcase of production-ready agent patterns. Is that right?**

No. The README for `browser-use-demo`, in Anthropic's `claude-quickstarts` repository, calls the demo a deliberately minimal, containerized reference, and its focus is browser-only (DOM) automation running in Docker. For production-readiness patterns, the README sends readers to a different project, the Computer Use Best Practices quickstart. That quickstart runs a full GUI agent natively on macOS, combining screenshot-and-click control with a Playwright browser tool. It pairs with Anthropic's computer-use best-practices guide, published at https://claude.com/blog/best-practices-for-computer-and-browser-use-with-claude. If your goal is a more reliable and cost-effective agent, the Computer Use Best Practices quickstart is the one the README recommends looking at.